**Writing an object on the `ant` command line without full JSON quoting**

Typing an object as strict JSON means quoting every key and string. The `ant` CLI for the Claude API takes that form for structured fields, but it also reads a lighter one that leaves keys bare and lets strings go unquoted:

```bash
ant beta:sessions create \
  --agent '{type: agent, id: agent_011CYm1BLqPXpQRk5khsSXrs, version: 1}' \
  --environment-id env_01595EKxaaTTGwwY3kyXdtbs \
  --title "CLI docs test session"
```

The `--agent` value shows this relaxed YAML-like syntax. Simple values need no structure, because each scalar field has a matching flag, such as `--title`. Sessions are a beta resource.